**Q: Checking my count: Anthropic's Product Management plugin has seven skills, the same number as its slash commands. Correct?**

That's right. The Product Management plugin in Anthropic's knowledge-work-plugins repository has seven slash commands and seven skills. The skills are `feature-spec`, `roadmap-management`, `stakeholder-comms`, `user-research-synthesis`, `competitive-analysis`, `metrics-tracking`, and `product-brainstorming`.

Each skill covers a body of product management subject matter. For example, `feature-spec` covers the structure of product requirements documents and acceptance criteria, while `metrics-tracking` covers dashboard design and review cadences. Skill names differ from command names: the brainstorming skill is `product-brainstorming`, whereas the command for brainstorming is `/brainstorm`.